# Design Note: Harness for an Asynchronous Claude Fable 5 Agent

**Goal.** Run Claude Fable 5 for a long stretch on a project while the user checks in only now and then.

**Task selection.** The assignment should be more difficult than what prior models received. Claude Fable 5 scopes it, raises its clarifying questions, and then does the work.

**Quality control.** The prompt states how verification happens. With an hourly interval filled into the recommended template, the instruction reads:

```text
Establish a method for checking your own work at an interval of one hour as you build. Run this every hour, verifying your work with subagents against the specification.
```

**Communication.** The agent needs a way to reach the user without finishing its turn. A client-side send-to-user tool provides it and delivers each message verbatim:

```json
{
  "name": "send_to_user",
  "description": "Display a message directly to the user. Use this for progress updates, partial results, or content the user must see exactly as written before the task finishes.",
  "input_schema": {
    "type": "object",
    "properties": {
      "message": {
        "type": "string",
        "description": "The content to display to the user."
      }
    },
    "required": ["message"]
  }
}
```

The harness renders the input in the UI and returns a simple acknowledgement as the tool result. Claude Fable 5 rarely calls the tool unless the system prompt tells it to, so the prompt includes that instruction.

**Skills.** Skills are the reusable instructions the agent works from. Claude Fable 5 does well at updating them mid-task from what it learns, so this design lets the agent edit them.